PwC partner Ussama Baggili rejects the common assumption that Claude Code is for developers and that non-technical users should begin somewhere simpler. In a Q&A with Anthropic, he recounted people saying, "Maybe we'll start with chat and then graduate to Claude Code," and called that view "very limited." His opinion is that starting with Claude Code at the beginning is a more optimal and natural path for continued progress into more technical work.